The OKX connector in the OKX-Global-ATK-Simple plugin, available in the Claude marketplace, provides read-only access to OKX. The plugin's listing describes OKX as "one of the largest crypto exchanges". Read-only means the connector retrieves information from the exchange, such as prices and account data, rather than changing anything there.